# How to set up console sign-in on a self-hosted Claude Managed Agents server

The console is the browser interface that a self-hosted Claude Managed Agents server serves at its API address. Before people can use it, an administrator configures sign-in, and this job is done once. If the goal is only to try the console on a single machine, the release's mock sign-in provider can be used instead of these steps.

1. **Configure single sign-on, including the terminal login.** The terminal login lets developers log in from a terminal, and it has an application registered in your identity provider. The console signs people in through that same application. In the issuer entry, put this application's audience at the top of `audiences`, because the console validates every token against the first entry of that list.

2. **Serve the console over HTTPS.** Place a TLS-terminating proxy in front of port 8400. Without it, sign-in over plain HTTP succeeds only at `localhost` or `127.0.0.1`.

3. **Register the console's address with the application.** In the identity provider, give the terminal-login application a second redirect URI, which is the server's HTTPS address ending in a slash, such as `https://cma.example.com/`. Then allow the origin, `https://cma.example.com`, for cross-origin (CORS) requests.

To confirm the result, open the address your applications call (here `https://cma.example.com/`), click **Continue with SSO**, and sign in through the identity provider. Use your own sign-in for this check, since the server API key doesn't work in the console.